PII removal is a guardrail that strips personally identifiable information from the responses of a Claude customer support chatbot. It has one exception: PII that is explicitly required and authorized. A second guardrail, avoiding contractual commitments, ensures that the agent makes no promises and enters no agreements that it lacks the authorization to make.